**Q: A PR to Anthropic's Terraform provider ships a state migration that probably works, but it doesn't demonstrate one of the required conditions. That's just a friendly non-blocking note, right?**

It is a blocking finding. Under REVIEW.md in anthropics/terraform-provider-anthropic, the two allowed cases (an error moved from apply to plan, and a break that comes with a state migration) each carry conditions, and the pull request has to show that they hold. A condition that is not met, or simply not shown, gets the usual blocking finding, and the reviewer names that condition. For a migration, an example is the requirement of an upgrader from every earlier schema `Version`, not only the latest. For a moved error, one condition is that the pull request shows the apply failing on the base.